**Contact extraction on Claude Haiku 4.5 succeeded, but `notes` vanished. What happened?**

*The source text clearly had notes. My schema:*

```json
{
  "type": "object",
  "properties": {
    "notes": { "type": "string" },
    "name": { "type": "string" },
    "email": { "type": "string" },
    "age": { "type": "integer" }
  },
  "required": ["name", "email"],
  "additionalProperties": false
}
```

`notes` is optional and listed first. With structured outputs, Claude Haiku 4.5 (and any model versioned 5.5 or lower, plus Claude Mythos Preview) writes properties in schema order and may skip optional ones. If it begins at `name`, it can't go back, and you get a successful response like this:

```json
{ "name": "John Smith", "email": "john@example.com", "age": 35 }
```

List `notes` after the required properties, or require every property and allow `null` where a value may be missing.